**The first model accepted my settings, so won't the second?**

*Experienced integrator:* My request passed validation on `claude-haiku-5-5` and then got refused. I figure it's already validated, so forwarding it to `claude-sonnet-5-5` can't fail on settings. True?

*Answer:* Not true as a rule. When you retry a refused request on another Claude model in your own code, the second model validates the request as usual. Passing validation on the first model earns nothing on the second, so the request's settings must fit the model that receives the retry. Before adding a model to your fallback list, compare the settings you send with what that model accepts, and adjust the ones that don't fit. This applies to any self-written retry that fires on `stop_reason: "refusal"`.